**Q: Seeing `respawn_failed` and `user_disconnected` in our `builtin_m365_call` logs from Claude Desktop. Meaning?**

Both mean that no tool ran. They are values of the `status` attribute on `builtin_m365_call`, the audit event that Claude Desktop on 3P emits for approved tool calls to the local Microsoft 365 connector.

- `user_disconnected`: the user isn't signed in to the connector.
- `respawn_failed`: the app couldn't start the connector or couldn't reach it.

The other possible values are `ok`, `error`, and `cancelled`. In a report that counts executed tool calls, leave out records with `user_disconnected` or `respawn_failed`.